The operations lead at a small marketing agency keeps a list of every add-on the team uses with Claude and what each one can do. A designer has asked for the add-on that moves finished animations into an editor for more work, and the lead needs to record exactly which actions it brings with it.

The add-on in question is Claude Motion to Mirage, a plugin in the Claude marketplace. Its listing has a Tools heading with a single entry:

```
import-claude-motion-from-url
```

That is the only tool the plugin provides, so the lead's record needs just one line. The single tool matches the plugin's stated job, which is importing a Claude Motion video into Mirage so that the video can be edited further in Mirage.